**Does my service account become useless with `disable_operator_only_auth` on?**

*I figured that setting cuts the operator service account out of Linked billing entirely.*

It removes one ability: billing a linked customer without that customer's access token. The service account can still manage user profiles and send the requests that you pay for yourself.

What changes is a request from the service account alone that sets `bill_to: "user_profile"` in `billing_policy` for a linked customer. That request gets `403 user_profile_not_billable`. The customer's status won't reveal the problem, because they still show as **Linked**, so watch your logs for that error. Linked billing is part of the Claude Platform OAuth beta, where behavior can change.